**A new line called "Chat and Cowork unified" showed up in our Claude Enterprise reporting. Are we being billed differently now?**

No. How usage is counted or billed does not change. The line is a reporting change tied to unified Claude, which brings chat and Claude Cowork together on web, desktop, and mobile. Once a member has unified Claude, most of their chat and Cowork usage is reported on that line. Pricing stays usage-based, so your spend can still move if members work differently. Account for the new line when you compare spend before and after the move, since most of a moved member's chat and Cowork usage now appears there.